**Getting secrets out of a plaintext file on a Linux workstation**

Tomasz runs the MCP Inspector on a minimal Linux install. It warns him on stderr that his OAuth tokens and `env:` values sit in `~/.mcp-inspector/secrets.json`, and he expects that fixing this means retyping every credential.

It doesn't. That file is the Inspector's file secret store, a fallback used when no OS keychain answers. If Tomasz installs libsecret and runs a Secret Service such as `gnome-keyring`, the next start selects the keychain and moves the file's contents into it, provided `MCP_INSPECTOR_SECRET_STORE` isn't set to `file` or `memory`.

Three rules govern the move. A value already in the keychain wins over the file's value. The file is deleted only once every entry is accounted for. A file that can't be decrypted, for example after its key was lost, is left in place.